BoardWise, an educational MCP server on the Claude marketplace for professionals facing state licensing-board matters, gives Claude four capabilities according to its listing. Claude can look up response deadlines specific to a jurisdiction, generate structured outlines for response letters, search the BoardWise library of educational guides, and surface curated resources. The listing attaches one condition to all of this: every response is general educational information and is not legal advice.